Verifying the signature on a JWT that names an agent in self-hosted Claude Managed Agents starts with the published key set, found at `<issuer>/.well-known/jwks.json` unless the server's `jwks_uri` setting gives another URL. An RSA key in that set is used with the `RS256` algorithm. The MCP server or gateway doing the check relies on two header values: `kid`, whose match identifies the key the signature must verify under, and `typ`, which must read `agent+jwt`.